Port 443 reachability is the thing to confirm when Anthropic fetches an issuer's signing keys and a Workload Identity Federation exchange returns `401 authentication_error` for a key problem. Such problems include a fetch of the JSON Web Key Set (JWKS) that failed, a JWKS that is stale, and a token signed by a key the JWKS lacks. That endpoint check applies to issuers in `discovery` and `explicit_url` modes. For an issuer in `inline` mode, the remedy is to update the issuer with the rotated keys.